# Decision Guide: Is a Playground the Right Tool, and Which Template Fits?

The Playground plugin in Anthropic's claude-plugins-official repository builds playgrounds, meaning single HTML files with controls, a live preview, and a prompt to copy. Two questions help decide whether and how to apply it.

## Does the request call for a playground?

The plugin's README says to use it when the user asks for an interactive playground, an explorer, or a visual tool for some topic. It adds that the plugin is especially suited to an input space that is large, visual, or structural and that is hard to express as plain text. A request that shows both signs matches that guidance most closely.

## What is the subject matter?

- **The user is deciding how something should look.** The `design-playground` template serves visual design decisions. Choices about components, layouts, spacing, color, and typography belong here.
- **The user is working with data or assembling a query.** The `data-explorer` template is for data and query building. It applies to SQL, APIs, pipelines, and regex.
- **The user is trying to learn or survey a topic.** The `concept-map` template is for learning and exploration. Concept maps, knowledge gaps, and scope mapping fall within it.

As an illustration, someone who asks for a visual tool to settle typography and spacing is asking about design, which points to `design-playground`. A person who wants an explorer for building a regex fits `data-explorer`, and one who wants to map gaps in their knowledge fits `concept-map`.